**Which `using` lines for Managed Agents types in C#?**

The compiler can't find `BetaCloudConfigParams` or the agent types. What namespaces?

**Answer:** The Anthropic C# SDK puts each type for Managed Agents (a beta feature) in the namespace of the resource it belongs to, and that namespace mirrors the path under `client.Beta`. Types for `client.Beta.Vaults` are in `Anthropic.Models.Beta.Vaults`, and the same pattern holds for agents, environments and sessions:

```csharp
using Anthropic.Models.Beta.Agents;
using Anthropic.Models.Beta.Environments;
using Anthropic.Models.Beta.Sessions;
```

Code that creates an environment and an agent needs the first two lines, and code that starts a session adds the third. When you aren't sure what a type is called, look it up in the SDK repository and don't guess at the name.